`IZoomVideoSDK`, the main interface of the Zoom Video SDK for Windows, has four session management methods according to the Zoom plugin's Windows API reference in anthropics/knowledge-work-plugins. `joinSession` takes a `ZoomVideoSDKSessionContext` reference and returns the session as an `IZoomVideoSDKSession*`. `getSessionInfo()` returns the same pointer type. `leaveSession(bool end)` returns `ZoomVideoSDKErrors`, while `isInSession()` returns a `bool`.

```cpp
// Session management
virtual IZoomVideoSDKSession* joinSession(ZoomVideoSDKSessionContext& params) = 0;
virtual ZoomVideoSDKErrors leaveSession(bool end) = 0;
virtual IZoomVideoSDKSession* getSessionInfo() = 0;
virtual bool isInSession() = 0;
```